**Pointing readers to the exact sentence in a long report**

A developer at a small investment club built a tool that answers questions about annual letters. Members like that each answer names a page, but they still scan dense paragraphs for the sentence behind a number.

The citations feature of the Claude API, which ties parts of an answer to passages in supplied documents, has a limitation with PDFs: it returns only page numbers, not a position on the page. It also returns `cited_text`, the quoted passage. The Claude Cookbook's Citations notebook pairs that text with PyMuPDF, a third-party Python library imported as `fitz`, to search the cited pages and write a new annotated PDF.

```python
# pip install anthropic pymupdf
import fitz  # PyMuPDF

doc = fitz.open(pdf_path)
page = doc[citation.start_page_number - 1]
for inst in page.search_for(citation.cited_text.strip()):
    page.add_highlight_annot(inst).update()
doc.save(output_pdf_path)
doc.close()
```

The search can come back empty on a page, so real code should handle that case.